Anthropic's Claude for commerce page presents the holiday season as a deadline that companies can meet this year. It says a company can fork the repo of Anthropic's commerce agent blueprint and choose its agent type, its industry, and how to build. The page's claim is that the company can then go live before code freeze and capture the year's holiday traffic in weeks.